**Q: I follow the usual advice and branch only on status code and `error.type`. Is that enough for local session 404s in the Compliance API?**

Here it isn't. The endpoints for local sessions (those running on users' machines) have two 404 responses that both carry `not_found_error`, and the message text is what separates them:

```text
Local session not found.
```

```text
Local sessions are not available.
```

The first concerns one session ID and is never transient; drop the ID if the session is absent from `GET /v1/compliance/apps/sessions/local`. The second means the endpoints are unavailable to your parent organization and can be temporary, so keep your IDs. Matching on status and type remains the general rule, and this pair is an exception where you must read the message.